A cartography hobbyist named Ilse sends enormous scans of old maps to Claude and asks where certain labels sit in the picture. The positions in the replies seem to refer to a smaller image than the one she sent, yet no warning ever came back.

The Claude Messages API has a setting for this case: `transformations.oversized_image` on an image content block. It decides what the server does when an image exceeds the model's maximum image size. Ilse never set it, so the default, `"downsize"`, applied. With `"downsize"`, the server scales the image down to fit, which changes the dimensions the model observes without telling the caller. Her requests behaved like this one:

```json
{
  "type": "image",
  "source": {"type": "url", "url": "https://example.com/map.png"},
  "transformations": {"oversized_image": "downsize"}
}
```

The other accepted value, `"error"`, rejects an oversized image instead of shrinking it.